# Design note: two keys for one Claude Platform workspace

**Scope.** This note covers a workspace that combines customer-owned storage (your own bucket) with a customer-managed key (CMEK). The setup appears in Enterprise Frontier Safeguards, which is in beta.

**The keys.** Such a workspace involves two distinct keys, and one key must not fill both roles.

- The *bucket's key* comes into being alongside the bucket, at the point where you create the bucket and roles. Its job is to encrypt the bucket.
- The *customer-managed key* is created in your key management service, which is AWS KMS, Google Cloud KMS, or Azure Key Vault. Anthropic encrypts your data with it, and it is the one you attach to the workspace.

**Coverage by data type.** What protects an object in the bucket depends on the kind of data it holds.

| Data in the bucket | Customer-managed key | Bucket's key |
| --- | --- | --- |
| Sealed Safety Data | Yes, applied by Anthropic before the write | Yes, applied by your storage service to the stored object |
| Transcripts | No | Yes |
| Safety Cases | No | Yes |

**Consequence.** Sealed Safety Data carries two layers of encryption, with the customer-managed key on the inside. After that key stops working, Anthropic can't decrypt the stored content, regardless of the state of the bucket's key. Transcripts and Safety Cases have a single layer, which belongs to the bucket's key.

**Order of setup.** The storage destination is connected to the organization under **Storage destinations** first, and the key is attached afterward. A workspace on Anthropic-managed storage needs no further step once the key is attached.